**Stopped by a Google page during setup**

An engineer at a manufacturing firm is setting up Claude for a tool that answers questions about equipment manuals. Partway through, a Google page appears with the words "Access blocked". She rereads her earlier steps looking for a mistake and considers subscribing again.

With Claude Models on Google Cloud (Anthropic managed), the Claude API run by Anthropic and reached through a Google Cloud project, the fix for this message lies with an administrator. The Claude Console, which opens at `platform.claude.com` from the Claude page in the Google Cloud console, has to be allowed in Google Workspace.

She should ask the firm's Google Workspace or Cloud Identity administrator to allow the Claude Console in Google Workspace. Quoting the "Access blocked" text and naming the Claude Console in the request tells the administrator what to act on.